# Worked example: extending Claude beyond email for a sales team

Priya leads a sales team whose company uses Google Workspace and has a Claude Team plan. Claude reaches outside services through connectors, and Priya already uses the Gmail connector to summarize customer threads. She could connect it because an Owner of the Claude organization had enabled Gmail, which Team and Enterprise plans require of an Owner or Primary Owner before it shows up for members.

Her first new question is about a product that has nothing to do with email. The team keeps some of its work in another service, and she wonders whether Claude can reach it. She opens the Connectors directory in claude.ai at `https://claude.ai/customize/connectors` and looks for that service. For anything other than Gmail, the approach is to locate the service's connector in the directory and then connect it. What she browses there includes verified integrations as well as community integrations.

Her second question concerns the rest of the company's Google tools. Priya is not the Google Workspace admin. That is Marco in IT, and he wants to know what falls to him. The Google Workspace connectors come with setup steps for someone in his role, so Priya forwards him the support article that lays them out, "Use Google Workspace connectors" (https://support.claude.com/en/articles/10166901-use-google-workspace-connectors).

Each need in this case has its own starting point:

* **Another service for Claude to use:** Priya searches the Connectors directory, among verified and community entries.
* **Admin setup for the Google Workspace connectors:** Marco follows the support article.
* **Gmail on the Team plan:** an Owner or Primary Owner of the Claude organization enables it.